**The design construct in the binder-gauntlet PD-L1 sample**

The design construct in the PD-L1 sample of binder-gauntlet, a skill in anthropics/life-sciences, is the bare IgV domain of human PD-L1: residues 18–132 of UniProt Q9NZQ7, 115 residues in all. It carries no glycans and has no membrane, and there is no PD-L2, the closest paralogue, to be selective against. For that reason the sample does not cover a membrane-proximal or glycan-shielded face.